**Collecting a response for every test input**

To have something to grade, you need Claude's response to each sample input in your evaluation dataset. Getting them means filling the prompt template's placeholder with one record at a time, sending each completed prompt to Claude and gathering what comes back, until all records are done. This stage, feeding the dataset through Claude, is the third of five steps in the prompt eval workflow from the Claude Academy course on Claude with Amazon Bedrock.